# Before and after: rewriting a vague computer use prompt

A team runs Claude Opus 5.5 with the Claude API's computer use tool, `computer_toolset_20260801`, to change a setting in a desktop inventory app every week.

**Before.** The user turn's `content` array held a screenshot first, followed by "Log in and fix the warehouse setting."

**After.** The text block comes first, and the screenshot image follows it:

```text
<robot_credentials>
username: inventory-bot
password: example-password
</robot_credentials>
1. Sign in with the credentials above.
2. Open Settings, then Locations.
3. Set Default warehouse to North. Use keyboard shortcuts for this dropdown.
4. Save, then tell me what the status bar at the bottom left says.
```

**What changed and why**

*Order.* Instruction text belongs ahead of the image. Click accuracy improves when the target is described before the image is processed.

*Steps.* The task is now well defined, with an explicit instruction per step. Because it repeats, the team also added example screenshots and tool calls from a successful run. Tips for issues that recur can go in the system prompt.

*Credentials.* The username and password sit inside XML tags. This carries a cost: computer use in applications that require login raises the risk of bad outcomes from prompt injection. Review Anthropic's guidance on mitigating jailbreaks and prompt injections before handing over credentials.

*Dropdown.* Earlier runs fumbled this control. Elements such as dropdowns and scrollbars can be hard for Claude to work by mouse, so step 3 asks for the keyboard.

*Status bar.* Step 4 names one element. Claude uses `zoom`, which captures a region at full resolution, for text too small to read in the normal screenshot, and a question about a specific region or element helps when it isn't zooming as expected.